Can tools for Claude be described with annotated Java classes? Yes, as a beta capability. A developer who marks up classes with annotations for tool use, or who simply sends requests to the Claude API, is working inside what the Claude API Java SDK supports. A developer looking for the Agent SDK in Java will find no such release, because the Agent SDK has not yet been made available for that language.